Devon is writing the server side of an inbox assistant for a recruiting agency. He needs to list the available one-click operations, and he needs to remember each button that the chat agent proposes so that a later click can find it. So far he has kept his own arrays.

The TypeScript `ActionsManager` class, from the Actions Specification (v2) of the email-agent demo in the anthropics/claude-agent-sdk-demos repository, covers both jobs. Templates are the reusable operation patterns, and instances are templates that the agent filled in with parameters.

```typescript
getTemplate(id: string): ActionTemplate | undefined
getAllTemplates(): ActionTemplate[]
registerInstance(instance: ActionInstance): void
getInstance(instanceId: string): ActionInstance | undefined
```

`getAllTemplates()` returns every loaded config, and `getTemplate(id)` returns one. `registerInstance(instance)` stores an agent-created instance under its `instanceId`, and `getInstance(instanceId)` retrieves it. Both single-item getters return `undefined` for an unknown ID, so Devon's code must handle that case.